You can tell whether your branch's pull request has been reviewed without leaving a Claude Code session. A red underline in the footer means reviewers requested changes, green means approval, yellow means review is still pending, and gray marks a draft. The underlined text is a link like "PR #446", opened in the browser with `Ctrl+click` on Windows or Linux and `Cmd+click` on macOS. After a merge or close it is no longer shown. This is Claude Code's PR review status badge, which relies on a GitHub token for GitHub repositories.